# Token and cost accounting in a Managed Agents session

Every session object in Claude Managed Agents, a beta feature of the Claude API, includes a `usage` object that holds cumulative figures for the session. This is the token and cost portion of it from a sample Create Session response:

```json
"usage": {
  "cache_creation": {
    "ephemeral_1h_input_tokens": 0,
    "ephemeral_5m_input_tokens": 0
  },
  "cache_read_input_tokens": 0,
  "input_tokens": 0,
  "list_cost": {"amount": "2500", "currency": "USD"},
  "output_tokens": 0
}
```

The two simplest counters describe what went in and what came out. `input_tokens` totals the input consumed, and `output_tokens` totals the output generated. Both cover all turns of the session, so neither is a per-message figure.

Prompt caching is reported in two places, one for writing and one for reading. Tokens spent creating cache entries are under `cache_creation`, which is an object and not a number, because it separates entries by time to live (TTL). Entries that last one hour are counted in `ephemeral_1h_input_tokens`, and entries that last five minutes are counted in `ephemeral_5m_input_tokens`. Reads have no such split: `cache_read_input_tokens` is a single total of tokens read from the prompt cache.

Money appears in `list_cost`, a `BetaMonetaryAmount` made of a string `amount` and a `currency`. It accumulates across all turns and is priced at public list rates. Until cost tracking is available for the session, the field is absent, so a missing `list_cost` does not show that the session was free.

All of these fields are optional, and the token counts are 64-bit integers (`int64`).